A plant with only export files, or with only live connectors, can still get a joined dataset from Claude for Manufacturing, since neither kind of input depends on the other and no connector is required. Where they are connected, three sources are read: Oracle NetSuite or Infor M3 as the ERP, the Microsoft 365 export folder, and a CMMS connector such as Limble, the worked example. These are the compatibility terms of Anthropic's `data-consolidate` skill.